**Scaling a self-hosted Claude Code fleet**

A self-hosted environment runs Claude Code cloud sessions on runners, which are processes that an operator deploys inside their own network. The feature is in public beta on Team and Enterprise plans. The operator's orchestrator decides when to add or remove runners.

Sizing starts from the one-owner-per-runner lock. A runner serves sessions from a single owner at a time, where an owner is a user or a Claude Tag agent. The minimum replica count is therefore the number of users and Claude Tag agents expected to be active concurrently. The `--capacity` flag does not lower that floor, because it controls parallelism within one owner's sessions and not across owners.

Two scaling approaches are available. A *fixed fleet* is a static set of runner replicas, scaled on the Prometheus metrics that each runner serves. *On-demand runners* come from the `claude self-hosted-runner orchestrator` subcommand. It polls Anthropic for sessions that are queued with no runner available, and it invokes the operator's `spawn-runner` hook to boot one runner per session.

The lock has a side effect on fixed fleets. By default, a session keeps its slot after its turn finishes, and the runner stays locked to that session's owner. Other owners' sessions cannot use the runner's free slots during that time. As a result, sessions can stay queued even though every runner is online. A cloud scheduled task that starts a new session at each run makes this more likely, since its idle sessions can fill every slot in the fleet.